**Listing the advisor tool alongside other tools (Claude Messages API, beta)**

The advisor tool, type `advisor_20260301`, lets a faster executor model consult a higher-intelligence advisor model mid-generation. It is in beta under the header `advisor-tool-2026-03-01`, and it composes with both server-side and client-side tools. All of them go in one `tools` array. This Python list pairs the advisor with web search and a custom `run_bash` tool:

```python
tools = [
    {
        "type": "web_search_20250305",
        "name": "web_search",
        "max_uses": 5,
    },
    {
        "type": "advisor_20260301",
        "name": "advisor",
        "model": "claude-opus-5-6",
    },
    {
        "name": "run_bash",
        "description": "Run a bash command",
        "input_schema": {
            "type": "object",
            "properties": {"command": {"type": "string"}},
        },
    },
]
```